"Ask the reviewer first" was the instruction given to an agent that writes import scripts for a record shop's catalog. It obeyed too literally and requested guidance before opening a single supplier file.

Anthropic's suggested timing block for the advisor tool draws the line this developer needs. The tool is a Claude API beta (header `advisor-tool-2026-03-01`) through which an executor model consults a stronger advisor model that reads the transcript. The block sorts activity into two kinds. Orientation covers finding files, fetching a source and seeing what's there. Substantive work covers writing, editing and declaring an answer. The call goes between them:

```text
Call advisor BEFORE substantive work — before writing, before committing to an interpretation, before building on an assumption. If the task requires orientation first (finding files, fetching a source, seeing what's there), do that, then call advisor.
```

With that text in the executor's system prompt, the intended order is to inspect the supplier files, call `advisor()`, and only then decide what each column means and write the script.